To get a first routine running in Claude Code, a user turns to one slash command. The abstract of the Code with Claude session on proactive agent workflows makes this its closing promise: after watching a routine built end to end and learning the trigger, context, and steering decisions behind it, attendees are "one /schedule command away" from a routine of their own. A routine here means the Claude Code feature that has the tool read a repo and open a pull request proactively, and `/schedule` is the command that sets it up.